**Q: I'm putting together a cost estimate. What's the fee for using fallback credit on Claude Platform, and how does the retry get priced?**

There is no fee: fallback credit itself has no charge. This beta feature (header `fallback-credit-2026-07-01`) changes the price of one part of a retry after a refusal. The tokens that the refused request read from its cache are billed at the cache read price of the fallback model, meaning the model you retry on, instead of that model's cache write price. Everything else in the retry is billed at the usual model prices. Cache read prices differ by model, so use the rate of the specific fallback model in your estimate.